The pia-generation skill, part of the privacy-legal plugin in Anthropic's claude-for-legal repository, drafts a Privacy Impact Assessment (PIA) in a team's own format. To learn that format, the skill tells Claude to read the `## PIA house style` section of this file:

```
~/.claude/plugins/config/claude-for-legal/privacy-legal/CLAUDE.md
```

Four things are recorded there: what triggers a PIA for this team, the structure template extracted from the seed PIA (a reference assessment the team supplied during the cold-start interview), the typical depth, and who signs off.